The Google-signed identity token that a GKE or Cloud Run workload pulls from the metadata server lasts roughly 1 hour, and its role in Workload Identity Federation is to be exchanged. Sending it to `POST /v1/oauth/token` yields a second token plus an `expires_in` figure counted in seconds. Claude API calls are made with that second one, returned as `access_token` and recognizable by the `sk-ant-oat01-` prefix.